`search_literature` is the tool named in the Claude marketplace listing for Scite. It is the only entry under the listing's Tools heading. Scite, which can be added to Claude from its page at claude.com/marketplace/plugins/scite, is described there as delivering answers grounded in peer-reviewed research that users can verify.